**Q: I run both RNA-seq and ATAC-seq. As I understand it, the two samplesheets in the nextflow-development skill differ only in the last column. Correct?**

Correct. In the formats given by the `nextflow-development` skill of Anthropic's Bio-Research plugin, both samplesheets (the CSV files that list each sample's reads) open with `sample,fastq_1,fastq_2`. The nf-core `rnaseq` sheet ends with `strandedness`, which the example sets to `auto`:

```csv
sample,fastq_1,fastq_2,strandedness
SAMPLE1,/abs/path/R1.fq.gz,/abs/path/R2.fq.gz,auto
```

The nf-core `atacseq` sheet ends with `replicate` instead:

```csv
sample,fastq_1,fastq_2,replicate
CONTROL,/abs/path/ctrl_R1.fq.gz,/abs/path/ctrl_R2.fq.gz,1
```

Both examples give the FASTQ files as absolute paths.